A week before handing a customer-support agent to another team, Tomás wants a second opinion on its configuration. The agent runs on Managed Agents, and his plan was to open Anthropic's published security guide in one window, open the agent's settings in another, and tick items off by hand. He does not want anything edited while he is only checking.

Claude Code has a command that makes this comparison. Version 2.1.304, released October 19, 2026, added `managed-agents-secure` to the `/claude-api` skill. It compares a Managed Agents agent's settings with Anthropic's published security guide, and it changes nothing. In a Claude Code session on that version or later, Tomás types:

```
/claude-api managed-agents-secure
```

Because the command leaves the agent's settings as they are, any adjustment afterwards is a separate step that Tomás decides on himself.